**Recognizing your own in-process MCP server**

Suppose a TypeScript Agent SDK application registers an in-process MCP server and needs to tell it apart from configured servers, whatever names those use. The name can't settle the question, but the origin can: registering an in-process server is something only the SDK host application can do, and no configured server can report that origin. The marker to check is a `source` equal to `sdk` on `McpServerProvenance`, which requires Agent SDK v0.3.274 or later.

```typescript
const isOwnServer = (s: McpServerProvenance) => s.source === "sdk";
```